The output template of `/research-synthesis`, a skill in Anthropic's Design plugin (repository anthropics/knowledge-work-plugins), is a Markdown report. It begins with this header:

```markdown
## Research Synthesis: [Study Name]
**Method:** [Interviews / Survey / Usability Test] | **Participants:** [X]
**Date:** [Date range] | **Researcher:** [Name]
```

Seven sections follow in order: Executive Summary (a 3-4 sentence overview of key findings), Key Themes, Insights → Opportunities, User Segments Identified, Recommendations, Questions for Further Research, and Methodology Notes.